**Q: Our admin added Datadog to Claude Tag halfway through an incident thread, and Claude isn't using it. Do we have to start over in a new thread?**

You don't have to. In a thread that already existed when the connector was added, ask Claude to use the service by name, for example by telling it to use Datadog to check the monitors. New threads behave differently: they pick up a newly added connector such as Datadog on their own, with no prompting. Either way, the channel has to be one where the Datadog connector is on.